**How often must forward proxy images be rebuilt, and how much do I redo?**

*I inherited a Claude Enterprise MCP tunnel stack whose images were built to include our forward proxy's CA. I'd assumed that was a one-time job.*

It recurs at three times: before each upgrade, before the forward proxy's CA changes, and after that CA changes. A CA change therefore accounts for two rebuilds.

The work each time is limited. Repeat only the five steps for adding the forward proxy's CA (certificate authority) to the images, and include pinning the digests, which is part of those steps. Ahead of an upgrade, build on the new release, since an upgrade keeps whatever digests you pinned earlier.